Before going on leave, a chemist at a paint manufacturer messages a teammate the ID of her formulation-notes agent so that he can carry on. He requests the ID and the server answers as if it had never existed.

Nothing is broken. Both people hold the `user` role on a self-hosted Claude Managed Agents server with single sign-on, and the `developer` role would behave the same way. A caller with either role can't see a resource created by someone else: it's missing from lists, and a request for its ID gets the response that an unknown ID gets. Neither role can share a resource with another caller or with a group.

The same rule hides everything created with the server API key, the shared key, before single sign-on was turned on. The `admin` role and the server API key still see and change everything.